The website address of a tenant firm appears in Anthropic's file, but the company name beside it differs from the one on the contract. A developer at a coworking-management product has to decide what that means.

For the zero data retention (ZDR) eligibility list on Claude Platform, the outcome for an end customer (a client company) depends on what matched:

- **The domain matches.** The end customer is eligible if the legal name on the list is the company that has the agreement with the platform. If it's another company, the end customer is not eligible through the list.
- **Only the legal name matches.** Eligibility follows after verifying that it's the company holding the agreement.
- **Nothing matches.** The end customer is not eligible through the list.

For end customers who don't match, the platform can still apply any criteria that Anthropic approved in writing.